**Where a new user should begin**

Mei, a graduate student writing analysis scripts for her lab, has just started using Claude Code. She learns there is a setting for how hard the model works and stalls on the choice. One labmate says to max it out for safety, and another says to use the minimum to stretch her usage.

The setting is the effort level, and the place to start is the default. It sits in the middle of the range and was not picked arbitrarily: it is tuned for each model to the level at which most tasks finish without overspending. Mei can run her first tasks there, see what comes back, and adjust afterward.

If she has already followed a labmate's advice and changed the level, one command inside Claude Code restores the model default:

```
/effort auto
```